While his agent drafts a product catalog, Hiroshi remembers that prices should be listed in euros. Later he sees it heading down the wrong path entirely and wants it to stop and change course.

For the first case, Claude Managed Agents accepts a `user.message` event, which kicks off, steers or resumes a session (one run of an agent). Steering mid-run is allowed, and the agent picks the message up at the next turn boundary. He posts this body to `/v1/sessions/$SESSION_ID/events`:

```json
{"events":[{"type":"user.message","content":[{"type":"text","text":"..."}]}]}
```

For the second case, he interrupts and redirects. He sends `{"type":"user.interrupt"}` followed by a `user.message` in the same `events` array:

```json
{"events":[{"type":"user.interrupt"},{"type":"user.message","content":[{"type":"text","text":"..."}]}]}
```

The interrupt comes first in the array, and the message after it carries the new direction.